Tax season shifts the load at an accounting-software firm every few days, and an engineer keeps opening a browser to adjust how much Claude API traffic each internal workspace may send. She would rather have her deployment script check the numbers and change them.

The Rate Limits API covers this. It reads the current rate limits of the organization and of its workspaces, and it sets workspace rate limits programmatically. A script can read the organization's limit first, decide on a lower value for the receipt-sorting workspace, and apply it.

Its write ability is for workspace rate limits, and those can't raise the organization's limits. More total capacity is a separate request, made with **Request tier increase** on the Rate limits page of the Claude Console. Per-workspace rate limit configuration isn't available on Claude Platform on AWS.